Was the case a violation or not? That overall answer is the one thing no reply to a Safety Case can omit in the beta Safety Cases API from Anthropic. It covers the entire case and has two possible values, `violation` and `no_violation`, sent in the `determination` field. Choosing `violation` adds an obligation to send `policy_categories`, while per-message `verdicts` may be included or skipped.